**Q: How do I show usage against the model's full context window in a Claude Code status line?**

Compute it yourself as `total_input_tokens * 100 / context_window_size`, using the two fields from the `context_window` object that Claude Code sends to your script on stdin. Don't lean on `context_window.used_percentage` for this: in a local session on v2.1.336 or later, it is measured against the auto-compact window unless auto-compact is turned off.

```bash
#!/bin/bash
input=$(cat)
TOTAL=$(echo "$input" | jq -r '.context_window.total_input_tokens')
SIZE=$(echo "$input" | jq -r '.context_window.context_window_size')
echo "$((TOTAL * 100 / SIZE))% of full context"
```